University students and adult learners aged 18+ are the intended users of a Claude plugin built around their own coursework. According to the plugin's marketplace listing on claude.com, it deals with the homework, assignments and exams of the courses a person is taking, and it also offers flashcards, quizzes, exam prep and study plans. That plugin is called Studytote, and it can be found in the Claude plugin marketplace.